Step 1 of "The path to an AI-native SDLC" (Anthropic, December 17, 2026) is to agree on overall targets. Engineering, security, product and release must be aligned on the same targets and desired outcomes, or teams can start working at cross purposes. The article advises picking one number for speed and one for quality. The speed number identifies the bottleneck, and the quality number ensures additional speed doesn't come from reducing the integrity of the final output.